Jamal once used a question bank that printed the same state-law notice under every item. By the tenth question he no longer saw it, and he worries that any study tool will do the same.

The `bar-prep-questions` skill in the Law Student plugin of Anthropic's claude-for-legal repository tells Claude to avoid this. A divergence tag, a note on whether the state's rule differs from the majority rule, goes inside the question and names the specific rule tested:

```
[CA does not diverge on UCC § 2-207 — this answer holds on the CA bar.]
```

Claude is told not to blanket-apply a subject-level tag across all questions, because students stop reading a repeated tag and it hides the divergences that matter. The tag is skipped when a question is California-specific by construction, such as a Community Property question on a state-specific essay day, since that framing is already explicit.